**Scope of the compaction and preserved-thinking rules**

The compaction and preserved-thinking rules on the Claude API (beta, header `compact-2026-09-04`) describe when earlier thinking stays valid after older messages are summarized. They concern only applications that meet two tests together. First, the application sends thinking blocks back to a model with preserved thinking, such as `claude-opus-5-5`, which checks those blocks against the conversation that produced them. Second, it keeps turns after the compaction block, or after a summary it wrote itself, or after a cut in the history. An application that fails either test can set these rules aside.